An engineer on a used-textbook marketplace assistant has the CloudFormation console open, ready to launch a fresh stack because Anthropic can no longer reach the company's Amazon S3 bucket. That move should be abandoned.

The bucket is customer-owned storage for Enterprise Frontier Safeguards (EFS), a beta feature of Claude Platform. When something has removed Anthropic's access, the goal is to put the IAM roles back exactly as they were, and the method depends on what created them: CloudFormation, Terraform, or your own tooling.

For roles that came from CloudFormation, three actions are off limits: deleting the stack, updating the stack, and creating a second stack for the same bucket. The engineer should contact the Anthropic account team at once. That contact is the prescribed step for a CloudFormation setup.